**No `KeyRegion` output in the EFS S3 Terraform? How do I tell where the KMS key lives?**

Use `BucketRegion`. In the Amazon S3 Terraform setup file for a customer-held bucket with Claude Platform's Enterprise Frontier Safeguards (EFS), that single output gives the region of both the bucket and its key.

Four outputs sit alongside the seven role ARNs:

- `BucketName`: the bucket.
- `BucketRegion`: the region shared by the bucket and the key.
- `KeyArn`: the ARN of the KMS key that encrypts the bucket.
- `TemplateVersion`: the version of the setup file.

```hcl
output "BucketRegion" {
  description = "The region of the bucket and key."
  value       = local.region
}
```

The values come from the customer's own apply of the file offered in the **Connect storage** dialog box, since the published copy is for review only.